**Answering a server's questions and finding the plan file**

Farah builds a deployment assistant on the Claude Agent SDK for TypeScript. One of its MCP (Model Context Protocol) servers sometimes asks for input in the middle of a task, and she wants her own code to respond. She also wants a hook, a piece of her code that runs on an agent event, to locate the agent's plan when it leaves plan mode.

Version 0.2.76 of the SDK addressed both goals. It added MCP elicitation hook types and the `SDKElicitationCompleteMessage` system message for handling MCP server input requests programmatically. Elicitation is the term for such an input request from a server.

The same release added a `planFilePath` field to the `ExitPlanMode` tool input for hooks and SDK consumers, so Farah's hook can read the plan's path from that field.